**Proposal: spend the next round on a breadth pass**

*An illustrative memo from a `/claude-api hillclimb` run that tunes the reference file behind a Claude-powered travel assistant.*

**Situation.** The test score has stayed within noise for three rounds, so we sorted the remaining train-split failures by root cause. We found twelve topics, such as pet fees, seat upgrades and lounge access, with one or two failing cases each.

**Why ordinary rounds will not fix it.** Each round, the analyzer reports the one behavior that most often costs the grade. A topic worth one or two cases never wins that contest, so this long tail stayed out of view until the root-cause sort exposed it.

**Preconditions.**

- Roughly a dozen dimensions, each contributing <=2 failures: met.
- No coverage in the artifact for any of them: met, since the reference file mentions none of the twelve.

**Plan.** Draft minimal coverage for all twelve topics in parallel, apply the drafts at once, and run the eval.

**Objection: we lose track of which change helped.** We are setting aside one-change-per-round on purpose. That rule exists for attribution, and the question here is coverage. The topics are independent of each other, and any single one would move the score too little to measure. A combined round covers more ground than the serial loop would in ten.

**Effect on the handback.** The breadth-pass version gets no special standing. When the loop ends, the codebase is set to the version that won on the test split, and the headline is that version's test-score delta against baseline. Because this run has a train and test split, both scores will already be on record from the per-round runs.